At a game studio, the device-management tooling delivers the AWS configuration files to a company folder instead of the usual spot in each user's home directory. Luca, who supports the developers, was about to write a login script that copies the files over every morning so Claude can see them.

Claude Desktop on 3P with Amazon Bedrock has a setting for this case. A named profile normally lives in `~/.aws/config` on macOS and Linux, or in `%USERPROFILE%\.aws\config` on Windows. When the AWS configuration files are not at the default location, Luca sets `inferenceBedrockAwsDir` to the directory that contains them. The value is the directory, not a single file. In the in-app configuration window, the field is **AWS config directory**, and it is needed only if the directory is not `~/.aws`.